# Exercise: Predict the Outcome of Four Edits to a Claude Messages Request in Java

Start from this standard request in the Anthropic Java SDK:

```java
import com.anthropic.models.messages.MessageCreateParams;
import com.anthropic.models.messages.Model;

MessageCreateParams params = MessageCreateParams.builder()
    .maxTokens(1024L)
    .addUserMessage("Hello, Claude")
    .model(Model.CLAUDE_OPUS_5_6)
    .build();
```

Two helper classes from `com.anthropic.core` appear below. `JsonMissing` marks a parameter as deliberately omitted, and `JsonValue` holds a raw JSON value. Apply each edit separately and decide what happens.

1. Delete the `.addUserMessage(...)` line.
2. Replace that line with `.messages(JsonMissing.of())`.
3. Pass `JsonMissing.of()` for `model` or for `maxTokens`.
4. Pass a `JsonValue` holding an undocumented value to `maxTokens`.

## Answers

1. The failure comes from `build()`. A builder normally raises an `IllegalStateException` when a required body parameter or property is left unset, and `messages` now is.
2. The required parameter is forcibly omitted, so the object builds. Calling `create()` then gets an error from the Claude API. Calling `createStreaming()` throws an exception, because that method rejects a request with `messages` omitted.
3. Both `create()` and `createStreaming()` throw an exception. Forced omission succeeds for only some required parameters, and these two are not among them.
4. Both methods throw an `AnthropicInvalidDataException`. Passing a `JsonValue` is the right technique for giving a documented body parameter an undocumented or unsupported value, as `.stopSequences(JsonValue.from("STOP"))` does by substituting a string for the documented list. On a Messages request it fails for `model`, for `maxTokens` and for a non-null `thinking` value, since the SDK reads those before the request is sent.